**Q: We have one PHP app and one Ruby app, and both need Claude Models on Google Cloud (Anthropic managed). What does each one install?**

Each installs the Anthropic SDK together with a Google auth library. In PHP, that is `anthropic-ai/sdk` plus `google/auth`:

```bash
composer require anthropic-ai/sdk google/auth
```

```php
use Anthropic\GoogleCloud\Client;

$client = new Client();
```

Ruby pairs the `anthropic` gem with `googleauth`:

```bash
gem install anthropic googleauth
```

```ruby
client = Anthropic::GoogleCloudClient.new
```

Watch the naming: PHP's class is `Client` inside the `Anthropic\GoogleCloud` namespace, while Ruby's is `GoogleCloudClient` under `Anthropic`. Both reach the Anthropic-operated Claude API through a Google Cloud project using Google credentials. The two clients are in beta, and each app should run the latest release of its SDK.